**Entry format for `managedMcpServers`**

`managedMcpServers`, the Claude Code managed setting that lets an organization provide MCP (Model Context Protocol) servers to every user, takes entries in the same shape as those in `.mcp.json`. One limit applies: an entry that names a command to run is skipped. What the setting provides are HTTP or SSE servers, so those are the entries that reach users.